On Google Cloud's Agent Platform, Enterprise Frontier Safeguards (EFS) relies on storage in the customer's own Google Cloud project: Cloud Storage buckets there hold encrypted copies of the prompts and responses that EFS covers. The feature is in beta. One firm restriction applies to what may pass through it: traffic that includes protected health information (PHI) must not use EFS, even when the customer has a Business Associate Agreement (BAA) with its cloud provider.